**Q: How long should the finished document be when using cim-builder, and why that length?**

The cim-builder skill in Anthropic's Investment Banking plugin sets a total length of 40-60 pages for a Confidential Information Memorandum (CIM), the document that presents a company in a sell-side M&A process. Its reasoning balances two needs. The CIM has to carry enough detail to inform first-round bids, and it has to avoid running so long that buyers won't read it. The skill states this in its drafting guidelines as "enough detail to inform first-round bids, not so long buyers won't read it".